Who may open the Claude Console for Claude Models on Google Cloud (Anthropic managed) is decided by Google Cloud IAM. A developer who holds only `roles/claude.user` can send messages, and someone with only `roles/claude.viewer` can read workspace resources, but those roles don't open the Console. Among the predefined roles, that ability comes solely from Claude Admin, `roles/claude.admin`, on the project.